**Choosing the Ending of a Claude API Cost-Optimization Report**

The last of six sections in a `/claude-api cost-optimize` report is "Next step / approvals needed." It follows the starting assumptions (scope, quality bar, baseline, platform, and pages fetched with dates), the token profile, the ranked shortlist, the proposed changes, and the levers skipped. That order is required, as are the shortlist's columns, and the rest of the format is flexible. The closing section can hold a measurement budget ask, an eval prerequisite, or "no changes recommended." Three questions pick among them.

**Did any lever clear the ranking floor?** A lever is a single cost-reducing change, and the floor is the threshold it must pass. If none did, write "no changes recommended." The pass has succeeded, and inventing a lever to fill the page would be the error.

**Is an eval missing?** An eval tests output quality so that a saving can be checked against a pass rate. When one is needed first, state it as a prerequisite. The workflow includes a minimal eval recipe. For a project that wants something fuller, name this command:

```
/claude-api build-eval
```

**Are measurement runs still unapproved?** Ask for a measurement budget.

Once an eval exists, tell the reader about both ways to use it:

| Route | What it tests |
|---|---|
| The cost workflow's validation step | The levers already on this report's shortlist, one change at a time, kept or reverted |
| `/claude-api hillclimb` with the goal "Cut cost per request" | Improvements that it finds through its own search |

The first route checks the ideas that the report already contains. The second isn't limited to the shortlist.